Kenji, a game developer, watches Claude Code in VS Code edit his physics code in a direction he dislikes. While Claude is still working he sends another message, then decides to take the files back to how they were earlier. When he tries to rewind the code, which restores files to an earlier point, VS Code shows `A message is still queued`.

Claude Code's recovery for this has two steps in a fixed order. First, Kenji stops Claude. Second, he follows the rest of the message, which carries the remaining instructions.

A second form of the message, `A /clear is still queued`, names a waiting `/clear` command instead of an ordinary message. It also appears when rewinding code in VS Code, and it gets the same treatment: stop Claude, then do what the rest of the message says.